**Our CI runners export their own Anthropic key. If my code sets a credential explicitly, which one do the C#, Go and Java SDKs use?**

Yours. In the C# v13, Go v2 and Java v3 SDKs (API version `2026-10-21`), a credential passed in code is the only one used, and no credential is read from environment variables or a profile on disk. For Java this is true whether `fromEnv()` is called before or after you set the credential.

Earlier versions could pick up the runner's key. In Go v1, `ANTHROPIC_API_KEY` and `ANTHROPIC_AUTH_TOKEN` won over `option.WithConfig`, `option.WithProfile` and `option.WithFederationTokenProvider`. In Java v2, a key or token that `fromEnv()` found could be sent alongside yours, or in place of it.